**Letter to a new teammate: our default for custom-tool agents on the Claude API**

Welcome. Your first draft of the inventory agent had a hand-written loop around the Messages API, so here is why we start with the SDK tool runner (beta) instead. The runner calls the API, executes our tool functions, feeds the results back and repeats until Claude stops calling tools.

You gave three reasons for writing the loop, and the runner answers each one.

First, our tool schemas are raw JSON Schema. That is fine: `betaTool()` in TypeScript and `@beta_tool` in Python take raw JSON Schema, with no Zod or Pydantic involved. The remaining SDKs describe tools with plain structs, maps or classes.

Second, you wanted to know reliably which message is the answer. Iteration finishes when no more tools are called, so whichever message the runner yielded last is the final response. If the intermediate turns don't interest you, most SDKs have a one-shot call, spelled `runner.until_done()`, `runner.runUntilDone()` or `RunToCompletion()` depending on the language.

Third, you wanted to look at tool errors and trim results before Claude sees them. Error interception and result modification are already runner features; `generate_tool_call_response()` and `generateToolResponse()` let you inspect a result before it goes back.

We do write the loop ourselves sometimes. Anthropic's tool runner page recommends a manual loop for three needs: human-in-the-loop approval, custom logging and conditional execution. If the inventory agent later gains a "write off stock" tool that a manager has to approve, that falls under the first need, and we will revisit the choice then. For now it only reads stock levels, so please rebuild it on the runner.